**When did Google Cloud customers get access to the full Claude Platform, and what exactly was announced?**

Anthropic announced on October 22, 2026 that Claude Models on Google Cloud (Anthropic managed) was generally available. The offering gives Google Cloud customers the full set of Claude Platform features while they keep three things on the Google side: Google Cloud IAM credentials for authentication, Google Cloud billing, and commitment retirement, meaning Claude usage draws down an existing Google Cloud commitment. It did not replace the other route, since Anthropic said Claude also remains available through the Google managed offering, in which Google is the data processor.